Claude Opus 5.6 (`claude-opus-5-6`) carries a data retention requirement. Two groups must meet it when they migrate Messages API code: those with zero data retention (ZDR) and those who use a cloud platform. The starting model makes no difference here. Even code on Claude Opus 5.5, whose thinking and tool choice settings carry over, should have this requirement checked first.